Mei, a mobile developer, has two GitHub accounts: one for work and one for weekend projects. On Saturday she signed GitHub's command-line tool in to the personal account, and on Monday Claude Desktop won't simply pick up where it left off with GitHub.

Her organization runs Claude Desktop on third-party inference, version 20.10192.0 or later, with the local GitHub connector (the server built into the app) and no `clientId` in its entry, so it uses her GitHub CLI sign-in. In that setup GitHub CLI keeps the token. Claude Desktop saves only her answer to the **Connect with your GitHub CLI sign-in?** prompt and the account name, then reads the token from GitHub CLI each time the connector starts. When GitHub CLI is later signed in to another account, she has to connect again; the prompt names the account she is approving.